Conversation Starters is section 7 of the Sales/BD template in the S&P Global plugin's tear-sheet skill, and it is the first part to be cut when space is constrained. It offers 2-3 suggested talking points, synthesized from the data earlier in the tear sheet and framed as questions. Each one must reference a specific strategic priority from Section 3, Strategic Priorities & Management Commentary. The template's reason for that rule is that generic questions are useless.